A custom SSH command or credential prompt defined in a git configuration file has no effect inside the `checkout` and `post-session` hooks of a Claude Code self-hosted runner at v2.1.280 or later (public beta, Team and Enterprise plans). Both `core.sshCommand` and `core.askPass` are disregarded there. The replacement lives in the runner's environment, which sessions inherit, so the session's git sees the same values and they must be free of credentials. Use `GIT_SSH_COMMAND` for the SSH command and `GIT_ASKPASS` for the prompt program.